A logistics company runs a freight-quoting agent with Claude Managed Agents on Claude Platform on AWS. An engineer filling in the architecture diagram has a blank box labeled "where stored data lives", and she can't find any setting that would let her pick a value for it.

The relevant concept is workspace geo, the data residency setting for where data is stored at rest and where endpoint processing such as code execution occurs. On Claude Platform on AWS, workspace geo is not configurable, so there is nothing for her to choose. Claude Managed Agents sessions on that platform run with an effective workspace geo of `"us"`, which is also the only workspace geo currently available. She can write `"us"` in the box. The location of model inference is governed separately by `inference_geo`, which Claude Platform on AWS does support.